**Edited `.env` while troubleshooting self-hosted Claude Managed Agents (Compose). What do I run so the change takes effect?**

Bring the stack up again:

```bash
docker compose up -d
```

That applies corrections such as a fixed `ANTHROPIC_API_KEY` (your Claude API key) or a new `CMA_DOCKER_SOCKET` value (the path to your Docker daemon's socket).

The terminal you use matters. The quickstart keeps one terminal for `docker compose` and another for the `ant` CLI, and the `ant` terminal has `ANTHROPIC_BASE_URL` set to `http://127.0.0.1:8400`. Run the command in the `docker compose` terminal, where that variable isn't set. In the `ant` terminal, Compose would pass the variable to the server, and the server would call itself instead of the Claude API. If your shell also sets `ANTHROPIC_API_KEY`, run `unset ANTHROPIC_API_KEY` first, because Compose uses the shell's value.